**Q: Which M3 calls does Claude for Manufacturing use for items and stock? I can't find a lot field anywhere.**

The lot is the field `BatchNumber`, returned by `MMS060MI_List`. The plugin's item and inventory reads map to Infor M3 and Oracle NetSuite as follows:

| What is read | Infor M3 call | NetSuite |
|---|---|---|
| Part master | `MMS200MI_SearchItem`, `MMS200MI_GetItmBasic` | `item`, `assemblyitem` |
| Item at a warehouse | `MMS200MI_GetItmWhsBasic`, `MMS200MI_GetItmWhsBal` | `item` by location |
| On hand by location and lot | `MMS060MI_List` | `inventorynumber`, `location` |

Besides `BatchNumber`, the on-hand call supplies `Location`, `BalanceIdStatus`, `ApprovedOnHandBalance` and `AllocatedQuantityBasicUom`.